**Q: I work in a big repo and usually launch Claude Code from my package's subfolder. Git commands that Claude runs fail with `Unable to create '…/index.lock'`. What's going on?**

Your starting folder is the likely cause. With Bash sandboxing on, a shell command that Claude runs can fail when it writes outside the writable folders. When you start Claude Code in a subfolder of a Git repository, the repository's `.git` folder can end up outside those writable folders, and Git then reports that it can't create the lock file.

Quit the session and restart Claude Code at the root of the repository. If you use a Git worktree, start at the root of that worktree.